What is the least a developer has to write to define a credential store for agents? A freelancer building a prototype for a client asks this because he wants the shortest working Terraform configuration.

In the Anthropic Terraform provider, which is in public beta, the `anthropic_beta_vault` resource manages a vault that stores credentials for use by agents during sessions. It has exactly one required argument: `display_name`. This is a String holding a human-readable name for the vault, and it must be 1-255 characters long. An empty name falls outside that range, and so does a name of 256 characters.

A minimal block needs only the name:

```terraform
resource "anthropic_beta_vault" "example_beta_vault" {
  display_name = "Example vault"
}
```

The other arguments he can set on this resource (`betas`, `deletion_protection` and `metadata`) are optional.